Computer use and browser use, two toolsets on the Claude API, are excluded from the automatic resizing that oversized images otherwise receive. When a screenshot or zoom image that your application returns in a `tool_result` exceeds the model's image limits, the API rejects it with a validation error. Your application therefore has two duties: reduce each such image to fit the limits before returning it, and scale the coordinates that Claude sends back to the dimensions of the real screen before acting on them.